**Why a Skill from Claude settings is missing in an M365 add-in**

A Skill (a reusable task recipe) that you enabled in your Claude settings may not show up in Claude for Excel, PowerPoint, Word, or Outlook. One cause is the connection mode. Claude for M365 doesn't offer Skills from Claude settings when it connects through a third-party platform, for example Amazon Bedrock, Google Cloud Vertex AI, Microsoft Foundry, or an LLM gateway. In that mode you can still use skills you upload, skills provided by your admin, and built-in skills.